**The `## Contents` list in a long reference file**

A `## Contents` list serves as the table of contents for a reference file bundled with an Agent Skill. Files longer than 100 lines should open with one, because it shows Claude the full scope of the available information even during a partial read.

```markdown
# API Reference

## Contents
- Authentication and setup
- Core methods (create, read, update, delete)
- Advanced features (batch operations, webhooks)
- Error handling patterns
- Code examples

## Authentication and setup
...

## Core methods
...
```

From that list, Claude can go on to read the whole file or jump to a particular part.